**Q: The Cookbook's multiagent proposal demo has a whole subagent for choosing case studies, but the library is tiny. Isn't that overkill?**

The design anticipates production scale. In the Claude Cookbook recipe "Multiagent: coordinate a specialist team", which uses the Claude Managed Agents beta, the `case_study_picker` subagent reads only seven files before choosing the two best matches for a prospect. In production it would read hundreds, since the fictional company, Northstar, keeps a library of a few hundred case studies.

Assigning that reading to a subagent means the volume sits in the picker's own context. The coordinator, the agent that sequences the specialists and writes the two-page proposal, receives the picker's report and uses the two selected case studies in the proposal's Proof section, without holding the full library.